`cursor_position` is a desktop-level action from computer use that returns the current (x, y) pixel coordinate of the cursor. The Browser Automation Demo, found in the browser-use-demo directory of Anthropic's claude-quickstarts GitHub repository, does not offer it. That demo gives Claude a custom browser tool built on Playwright, and its README names `cursor_position` as the computer use action left out of the browser tool.